Before tearing down a working deployment, the developer of a subtitle-editing tool rereads the error: Anthropic can't check the bucket's setup. He had been about to rebuild the Amazon S3 bucket from scratch.

A smaller step comes first. In Enterprise Frontier Safeguards (EFS, beta), customer-owned storage is chosen per workspace in the Claude Console through two settings, **Sealed Safety Data storage** and **Safety Case and Transcript storage**. When a save fails because Anthropic can't check the bucket's setup, confirm that your bucket remains selected under both settings, then save once more. The same response applies when the error says only that workspace settings failed to update.

If the second save brings the error back, he should contact his Anthropic account team. Picking some other bucket for the transcript setting is risky, because a different bucket might not receive Transcripts and Safety Cases even when the save succeeds.